**How long Claude Code caches Bedrock credentials**

A fixed 1-hour cache was the older rule for exported Bedrock credentials in Claude Code. On June 12, 2026, release 2.1.176 replaced that set duration with the credentials' own `Expiration` value, keeping them cached up to that point. The improvement applies to credentials that come from `awsCredentialExport`.